**Q: ZDR is enabled for us and we've got metrics logging turned on in Claude Code. So are the usage stats also never kept?**

They may be kept. When metrics logging is enabled in Claude Code, productivity data is exempt from zero data retention (ZDR) and may be retained. Usage statistics are an example of that productivity data.

ZDR is about customer prompts and responses: it prevents them from being stored at rest after the API response is returned, except where needed to comply with law or combat misuse. The productivity data is carved out from that arrangement. If you are describing your Claude Code setup to colleagues, list metrics logging as an exception: with it on, usage statistics and similar productivity data can be retained despite ZDR.